Mend AppSec MCP, the Claude marketplace listing that brings Mend.io application security (AppSec) intelligence into Claude, includes five custom SAST protocol tools. In the order the listing gives them, they are `mend-custom-sast-protocol-guide`, `mend-custom-sast-protocol-validate`, `mend-custom-sast-protocol-upload`, `mend-custom-sast-protocol-download` and `mend-custom-sast-protocol-approve`. They sit in the same tool list as others such as `mend-findings` and `mend-cli`.